The `tabular-review` skill in Anthropic's claude-for-legal corporate-legal plugin has an instruction for cases where extracting data points reveals an issue. Claude is told to note the issue and suggest running the plugin's `diligence-issue-extraction` skill on that document. The skill gives two examples of such an issue: a MAC clause that references a specific earnings target, and a poison pill.